**Checklist for replacing the sample server API key on Kubernetes, please. Self-hosted Claude Managed Agents, upgrading from 0.17.0 or earlier.**

With no session running:

1. Disable automated sync (Argo CD, for example) until everything runs again and its source matches your deployment.
2. Stop clients and your own workers. Wait `sandbox.idleTimeout` plus 1 minute so sandboxes save memory store files: 6 minutes by default, 31 on 0.15.0 or earlier.
3. Set a key from `openssl rand -hex 32` as `CMA_SERVER__API_KEY` in the `cma-server-keys` Secret (`cma-onprem-server` with earlier names). Edit nothing else, because the encryption key is there too.
4. Save the logs, which the restart erases:

   ```bash
   kubectl -n cma-server logs -l anthropic.com/role=server --prefix --tail=-1 > incident.log
   ```

5. Scale the server Deployment to zero, then up once its pods are gone.
6. Give clients the key, and restart them and your workers.